**Worked example: a morning summary from the inbox-manager skill**

The triage rules for the inbox-manager skill, part of Anthropic's Small Business plugin, include an example built on a made-up business, Okonkwo Mechanical. Ray, whose inbox it is, has 63 new emails since the previous afternoon. The summary has four sections: "Needs you," "Drafted and waiting," "Handled" and "Handed off."

"Needs you," the bucket for items the owner must act on personally, holds four entries:

1. A Bexar County permit renewal for the mechanical contractor license, USD 340, which expires Friday. Missing it stops work on three active jobs.
2. A USD 4,200 change order from Delgado Properties that needs a yes or a no before a Thursday board meeting.
3. A second, unhappy email from customer Marisol Reyes.
4. A price that Ray promised Fitzgerald & Co for Wednesday, a day that has now arrived.

The first entry is a hard deadline, a signal that covers permits, insurance renewals, tax notices and bid due dates. The fourth is a promise that has come due. Legal or regulatory mail, such as a contract, lien notice, agency letter or subpoena, would also qualify for the bucket.

Claude is told to rank these items by consequence, not arrival time, by asking what happens if one is missed for 24 hours. A license lapsing on Friday therefore outranks a vendor question from an hour ago, even though the vendor email is newer.

The rest of the summary shows 11 replies drafted and waiting, 48 emails handled, and 3 handed off: 2 vendor bills to `ap-processor` and 1 web form inquiry to `speed-to-lead`.